**Launch checklist for a product-help chat built on the Messages API**

Work through these items in order before releasing a chat feature that answers customers with Claude.

1. **Let Claude admit when it doesn't know.** Allowing uncertainty is one technique for minimizing hallucinations in Claude's outputs. Add an instruction such as "If you aren't sure whether the product supports this, say so."

2. **Get the prompt working before chasing speed.** Engineer a prompt that performs well without model or prompt constraints first. Reducing latency prematurely might hide what top performance looks like.

3. **Stream the replies.** Streaming lets the model start returning its response before the full output is complete. Streamed Messages API responses arrive incrementally over server-sent events, so the chat window can update as the output comes in. Watch time to first token (TTFT), the time between sending the prompt and the first generated token, since it's particularly relevant for a responsive streaming experience.

4. **Control length with care.** Ask for a limit in sentences or paragraphs, which works better than a word count because models count tokens instead of words. Treat `max_tokens` as a hard cutoff: when a response reaches it, the API ends the response, perhaps mid-sentence or mid-word.

5. **Measure the remaining wait.** The Claude API skill provides the `/claude-api latency-optimize` command, which you run in Claude Code. It measures where your application waits for the Claude API and tests changes that shorten the wait without lowering output quality.